A litigation associate inherits a dispute from a colleague who has gone on leave, and the client is calling this afternoon. He needs to know where the case stands, what has happened so far, and what is due next.

The `matter-brief` skill in the Referent plugin for Claude is made for this moment. It gets a user up to speed on a matter, meaning a piece of client work, held in Referent. It covers status, chronology, upcoming deadlines, recent documents and correspondence, open tasks, and financial position. Its listing in the Claude marketplace says to use it when the user asks what is happening on a matter.

With the plugin added and Claude connected to his firm's Referent workspace over MCP, the associate asks Claude what is happening on the dispute, which is the kind of request that `matter-brief` is meant for.